Reusing existing code is enough to ingest records of Anthropic preserving content, provided that code already parses `anthropic_access` activities from the Claude Platform Compliance API Activity Feed. Preservation records carry identical fields, among them `id`, `created_at`, `accessed_at`, `organization_id`, `organization_uuid` and `transparency_log_leaf_index` (the transparency log is in beta). The excerpt below shows the remaining fields of a sample. Access Transparency labels such a record `cmek_preserve`.

```json
{
  "type": "cmek_preserve",
  "actor": { "type": "anthropic_actor", "email_address": null },
  "resource_details": { "type": "message", "id": "msg_0ExampleExampleExample" },
  "accessor_department": "Safeguards",
  "reason_code": "policy_violation_investigation"
}
```